A self-hosted sandbox worker for Claude Managed Agents loops until something cancels it, so a TypeScript process needs a route from SIGINT or SIGTERM to that loop. Create an `AbortController`, register one `process.once` handler per signal that aborts it, and pass `ctrl.signal` as the `signal` option of `EnvironmentWorker`, the beta worker class in the Anthropic TypeScript SDK.

```typescript
const ctrl = new AbortController();
process.once("SIGINT", () => ctrl.abort());
process.once("SIGTERM", () => ctrl.abort());

// client: Anthropic client; environmentId / environmentKey: the environment's ID and key
await new EnvironmentWorker({ client, environmentId, environmentKey, workdir: "/workspace", signal: ctrl.signal }).run();
```